Giving employees "the space and time to test, learn and discover what good prompting looks like" was something one company saw as its own responsibility when it formalized and expanded its AI assistant tooling in mid-2024. The approach was top-down and came from the founders, whose aim was to empower staff by making them familiar with the technology. The company was Canva, and the words belong to Samantha Garrett, head of the internal AI Solutions team in Canva's IT Department, as quoted in an Anthropic customer story.